**Knowing when a design has one thing too many**

A wedding planner is nearly happy with her new portfolio page, but something feels overdone. It has a ribbon motif, a gold divider, a shadowed frame around each photo and a decorative monogram, and she cannot say which one is the problem.

Anthropic's frontend-design skill, found in the claude-plugins-official repository, borrows a model for restraint from fashion. It asks Claude to consider Chanel's advice: "before leaving the house, take a look in the mirror and remove one accessory."

Applied to interface work, the mirror is a last look at the finished design, and the accessory is a decorative element. The advice sits alongside the skill's broader instruction to cut any decoration that does not serve the brief. On the planner's page, that final look might end with the gold divider gone.